**Which List Plugins filter to use**

Unfiltered, the Claude API's `GET /v1/organizations/plugins` returns the Plugins created under a Claude Enterprise organization, newest first, drawn from the organization's own plugin marketplaces and from members' personal plugin marketplaces alike. (Claude Platform, or Claude Console, organizations and organizations with HIPAA readiness enabled cannot use the Plugins API.) Optional query parameters narrow that list, and the right one depends on the question being asked.

**You want only what the organization's marketplaces hold.** Set `owner_type=organization`.

**You want what members keep in personal marketplaces, across all members.** Set `owner_type=user`. These two values, `organization` and `user`, are the only ones that `owner_type` takes.

**You want one person's Plugins.** Pass that member's ID, which starts with `user_`, as `owner_user_id`. The result is limited to that member's personal plugin marketplaces. The ID of a member who has been removed is still accepted.

**You want the contents of a single marketplace.** Pass its ID, which starts with `marketplace_`, as `marketplace_id`.

**You want Plugins created in a certain period.** Four bounds take RFC 3339 timestamps: `created_at[gt]`, `created_at[gte]`, `created_at[lt]` and `created_at[lte]`. They can be combined, so a lower bound and an upper bound together define a window. This request asks for Plugins created in March 2026:

```bash
curl -G https://api.anthropic.com/v1/organizations/plugins \
    --data-urlencode 'created_at[gte]=2026-03-01T00:00:00Z' \
    --data-urlencode 'created_at[lt]=2026-04-01T00:00:00Z' \
    -H 'anthropic-version: 2026-10-21' \
    -H "Authorization: Bearer $ANTHROPIC_API_KEY"
```